# Decision guide: no `available` token in a Resumable Messages response

With the Resumable Messages beta of the Claude API (header `resumption-2026-10-08`), every response carries `stop_details`. The first question is whether `stop_details.resumption` is `{"type": "available", "token": "..."}`. If so, the turn can be resumed. Because new resumption types can be added beside `unavailable` and `available_on_other_model`, treat every value other than `available` as having no such token, and let `stop_reason` pick the next step.

| `stop_reason` | What to do |
| --- | --- |
| A value such as `end_turn` | The turn is over. Handle this as its last response. |
| `tool_use` | Append this response's `content` to the turn's `assistant` message, then process client tools. |
| `refusal` | Do not run the tool calls in this response. |
| `schema_enforcement_failed` | Throw the response away, and do not run its tool calls. This case is rare. |
| `model_context_window_exceeded` | Handle it as a response that has no token. |
| `max_tokens`, `server_timeout`, `pause_turn` | The resumption type is something else, such as `unavailable`. Handle it as a response that has no token. |

Two rows are easy to get wrong.

At `tool_use`, the calls for client tools (tools that your application runs) may be spread over the turn. A turn can span several responses, and the earlier ones can contain tool calls as well, so looking only at the final response can miss some.

At `max_tokens`, the stop reason alone does not tell you that the turn can continue. The same stop reason occurs both with an `available` token and without one, which is why the token check comes first.